An engineer at an airline is linking a crew-rostering MCP server to claude.ai. The deployment host isn't allowed to reach `api.anthropic.com`, and she needs to decide where certificates will come from.

An MCP tunnel in Claude Enterprise offers three options for the proxy's certificate and its certificate authority (CA). She picks the first that fits:

1. **Your own server certificate**, when the CA key must stay out of the deployment. She would create a dedicated CA, then issue and renew the certificate.
2. **Your own CA**, when the deployment can't have a setup token or access to `api.anthropic.com`. She creates the CA, and its key is in the deployment.
3. **Setup token**, when neither of the others fits. The CA key is in the deployment.

Nothing requires keeping her key off the host, so the second option fits. She tells the Owner that no setup token is needed.